**Migration note: moving a Claude chat product from client-side to server-side fallback**

Our chat product requests Claude Opus 5.6. When that model declines a request (a refusal), a second model, the fallback model, takes over. We are replacing client-side fallback with server-side fallback, where the request carries a `fallbacks` value and the API performs the retry.

*What stays the same.* After a fallback, the conversation remains on whichever model produced the answer. Earlier `thinking` and `redacted_thinking` blocks are handled for us under both approaches.

*What changes.* The mechanism that holds the conversation in place is different. Claude Platform has two mechanisms with one purpose, and each is tied to one style of fallback.

| Style of fallback | What keeps later turns on the answering model |
| --- | --- |
| Client-side fallback (old) | Fallback state |
| Server-side fallback (new) | Sticky routing |

Until now, the fallback state kept follow-up messages on the model that had answered. After the move, sticky routing does that work. Internal notes that mention fallback state describe the client-side setup and need updating.

*The list we will send.* Each entry must be a permitted fallback model of Claude Opus 5.6, which allows `claude-opus-5-5`, `claude-opus-5` and `claude-opus-4-8`. A model that we can't access counts as not permitted.

```json
"fallbacks": "default"
```

The value above is the alternative to a list, and the Models API doesn't publish the routing that it uses.

*Option we rejected.* A refusal can also be handled wholly in application code. Our code would detect the refusal, send the request to a second model, and keep the conversation on that model. We preferred not to maintain those three steps ourselves.